Registering hooks according to the result of a fetch or MCP call became possible for Claude Code mods in version 2.1.335, which supports calling `on()` from within a mod's `session.start` hook. A mod that wants to know who sent a Stop, and how that Stop arrived, can read two additions from the same release: `source` and `via` on the `session.stop` event.